Which comes first, handing over the job or listening for progress? A developer automating a university's timetable checks wrote it the way most request code reads: submit the task, then connect. For a Claude Managed Agents (beta) session with dynamic workflows, the order is reversed. Open the event stream, then send the `user.message`, then iterate. In Python the send sits inside the `with` block, ahead of the `for` loop (`task` is the request text):

```python
with client.beta.sessions.events.stream(session.id) as stream:
    client.beta.sessions.events.send(
        session.id,
        events=[{"type": "user.message", "content": [{"type": "text", "text": task}]}],
    )
    for event in stream:
        ...
```

TypeScript awaits the stream call before the send:

```typescript
const stream = await client.beta.sessions.events.stream(session.id);
await client.beta.sessions.events.send(session.id, {
  events: [{ type: "user.message", content: [{ type: "text", text: task }] }],
});
```

The loop then tracks each workflow run from `workflow_run.created` to `workflow_run.status_ended` on that one stream.